A consultant has drafted a Zoom integration for a client and wants to compare it with real code before handing it over. For validating work done with Rivet, Zoom's JavaScript package `@zoom/rivet`, the Rivet Reference Map in the partner-built Zoom plugin (anthropics/knowledge-work-plugins) points to four GitHub repositories under the heading "Important Links for Validation".

The Rivet sample app is `zoom/rivet-javascript-sample`, at https://github.com/zoom/rivet-javascript-sample. The ISV starter sample is `zoom/isv-rivet-starter`, at https://github.com/zoom/isv-rivet-starter. The Rivet server sample is `zoom/Rivet-Server-Sample`, at https://github.com/zoom/Rivet-Server-Sample. The fourth, `zoom/rivet-javascript` at https://github.com/zoom/rivet-javascript, holds the Rivet package source. Three of the four are samples that the consultant can read beside the draft, and the package source is the place to check a class or method name.